**My plugin's MCP server imports a few npm packages. I've always kept `node_modules` out of git. Claude Desktop on 3P installs dependencies when it pulls the plugin from our marketplace, right?**

It doesn't. Claude Desktop on 3P never runs `npm install` for plugins that come from your organization's marketplace, so the dependencies have to ship with the plugin. The rule applies whenever a plugin's hooks or MCP servers import npm packages.

How you ship them depends on how the marketplace is hosted. With a git-hosted marketplace, commit the plugin's `node_modules` folder to the repository alongside its other files. With an HTTPS-hosted marketplace, include the plugin's `node_modules` folder inside the plugin's zip archive.